The first host of a Claude Enterprise MCP tunnel on Docker Compose is the host set up first, and added hosts use its server certificate and certificate authority (CA). To remove it while keeping those added hosts, promote one of them. Copy everything in `data/` except `connect-token` from the first host, with the same owner and mode. Delete any transfer copy but keep your backup of `data/`. Then move the daily renewal to the promoted host and create both containers again there.